An industry-specific Model Context Protocol extension can remain an extension indefinitely, because not every extension belongs in the core protocol. For one that does fit, the move into the core is possible (MAY) and SHOULD be handled as a Standards Track SEP, which the core maintainers review separately. SEP-2133, the MCP proposal created 2025-01-21 and kept as a Final historical record, calls this optional step promotion to the core protocol.